**Q: My designer billed me in December and I paid in January. Since the bill is dated December, the tax-season-organizer skill puts it on the earlier year's 1099 total, correct?**

No, it goes to the later year. The Connector Query Guide for this skill in Anthropic's small-business plugin says 1099 totals are by payment date, so a bill dated in December and paid in January belongs to the year of the January payment. For Xero, the skill has Claude read the payment date from the bill's payments, or from `fully_paid_on_date` where the connector exposes that field. Claude is also told to pull bills from both calendar years around the boundary and then sum each contact's amounts by payment year.